`web_search` and `web_fetch`, the web tools of Claude Managed Agents (beta), run on Anthropic's servers even when the agent uses a self-hosted sandbox. Your firewall therefore places no limit on them. Restrict each tool through its domain lists. The recommended setup is an allowlist in `allowed_domains` on each tool: the sites the agent needs on `web_fetch`, and the sites you want results from on `web_search`.